`chooseRestWebhookChain(query)` is a TypeScript function in the Zoom plugin's REST + webhooks chaining guide (Anthropic's knowledge-work-plugins repository). It returns a `SkillChain`, whose `selectedSkills` and `executionOrder` hold the same list. The list always opens with `zoom-general`. It gains `zoom-oauth` when either REST or webhooks are needed, followed by `zoom-rest-api` for REST and `zoom-webhooks` for webhooks.

```ts
export type SkillChain = {
  selectedSkills: string[];
  executionOrder: string[];
};

const selectedSkills = ['zoom-general'];
if (needsRest || needsWebhook) selectedSkills.push('zoom-oauth');
if (needsRest) selectedSkills.push('zoom-rest-api');
if (needsWebhook) selectedSkills.push('zoom-webhooks');
```